An IT administrator named Hana gets a request from the marketing department: they want Claude inside their Slack channels. Before she agrees, she has two questions. Does the company's account qualify, and who decides which company systems Claude can reach?

The product in question is Claude Tag, which adds Claude to a channel in a team workspace like Slack. It is available for Team and Enterprise accounts, so Hana first confirms that her company has one of those two. On the second question, Claude Tag was designed with organizations in mind, and it gives the organization full control over how much access Claude has to sensitive data and tools. Hana's company therefore chooses which data and tools to open to Claude, and how far, when it brings Claude into marketing's channels.